The use cases page of Claude Academy, found at academy.claude.com/use-cases, is a collection of practical examples to browse. Its examples span five kinds of work: research, writing, coding, analysis, and everyday tasks. The collection is meant both for people who work solo and for people who work with a team.